**Q: We want Claude to always filter by date range first when it queries our database. That's a database thing, so it's a job for MCP, correct?**

The rule itself belongs in a Skill. Anthropic's guide "Skills explained" (March 5, 2026) draws the line this way: the Model Context Protocol (MCP) connects Claude to data, and Skills, which are folders of instructions, scripts and resources, teach Claude what to do with that data. Accessing the database or Excel files in the first place is MCP. Procedures such as "when querying our database, always filter by date range first" or "format Excel reports with these specific formulas" are Skills. The guide recommends using both together: MCP for connectivity, Skills for procedural knowledge.